Priya runs platform engineering at a logistics company whose organization requires self-hosted compute. She added a pull request check that asks a model how risky each change is, and she never sees low, medium or high. The condition in her rule keeps reading `error`.

Her check is a custom classifier in Claude Approvals, the feature that decides who must approve a pull request (public beta, Team and Enterprise plans). A custom classifier lives in `.claude/classifiers/<name>/`, and rules refer to it as `repo/<name>`. Each of its runs is a Claude Code cloud session on Anthropic's infrastructure. When an organization requires self-hosted compute, a rule's condition reads `error` in place of that run's answer.

Priya's rules can also decide from paths (which files changed) and facts (details such as lines changed or who opened the pull request).